**Q: I've been volunteered to build our team's agent. Someone mentioned "Managed Agents." What is that, and where do I get a quick intro?**

Claude Managed Agents is a way for Claude to run an agent with its own tools and memory. It is relevant to your role, since the Claude Managed Agents API is one of the two most common ways to configure a multiplayer agent (one that works with a whole team), the other being Claude Tag. For a fast introduction, Claude Academy has a tutorial called "What is Claude Managed Agents?", a four-minute look aimed at whoever will build a team's agent. Claude Academy's course on human-agent teams recommends that tutorial as a way to go deeper.